Marcus is clearing a long backlog of failing unit tests with Claude Code. Claude fixes a few, ends its turn, and Marcus types "keep going" again, for the ninth time that afternoon.

The `/goal` command removes that chore. It arrived in Claude Code 2.1.139 on May 11, 2026: the user sets a completion condition, and Claude keeps working across turns until the condition is met. Marcus can use `/goal` to set a condition such as the whole test suite passing, then leave Claude to continue. At release the command worked in interactive mode, in `-p` runs, and in Remote Control. While Claude worked, an overlay panel showed live elapsed time, turns, and tokens, which lets Marcus watch how much the effort is consuming.